For a major corporate action, a draft adapted from an earlier consent may not be enough. A user requesting such a consent is therefore meant to see a caution before any drafting begins: consider outside counsel review before circulation, and say whether a draft is still wanted. The caution is headed "Outside counsel review recommended." It is triggered by the review-flag classification, which covers major one-offs like dissolution or equity issuance to a new investor, in the written-consent skill of Anthropic's claude-for-legal corporate-legal plugin.